# Pre-flight checklist: restricted Claude Code runs that load a plugin and an MCP approval tool

This checklist applies to a non-interactive Claude Code command (`-p`) of the following shape:

```bash
claude --restricted -p --plugin-dir ./my-plugin \
  --mcp-config ./mcp.json \
  --permission-prompt-tool mcp__permissions__approve "query"
```

- **Check the version.** `--restricted`, the mode for evaluation harnesses, requires v2.1.248 or later.
- **List the tools the task needs.** Restricted mode drops WebFetch and the built-in tools that run commands or code. Name any such tool individually in `--tools` to keep it.
- **Account for what the flags bring in.** The plugin and the MCP servers in this command can still run commands under `--restricted`, and so can hooks passed with flags.
- **Verify each plugin path.** `--plugin-dir` accepts a directory, a `.zip` archive, or a folder holding several plugins, and loads them for this session only. Two paths mean two flags: `--plugin-dir A --plugin-dir B.zip`.
- **Use the approval tool's full name.** `--permission-prompt-tool` selects the MCP tool that handles permission prompts in non-interactive mode. The name follows `mcp__<server>__<tool>`, and the server has to be one that this run loads.
- **Allow for startup time.** The first turn waits for the approval tool's server to connect, for at most the `MCP_TIMEOUT` startup timeout. The default is 30 seconds.
- **Expect some approvals to be overturned.** From v2.1.199 on, if the approval tool returns `allow` for an MCP tool marked as requiring user interaction, Claude Code turns that result into a deny.